An operations manager at a freight brokerage started with three AI agents and now has a dozen, with more requested each quarter. Work begins whenever a delay, a cancellation or a damage report comes in, and nobody can write down the order of steps beforehand. Her engineers say the direct links between agents have become unmanageable.

Anthropic's guidance in "Multi-agent coordination patterns," dated April 10, 2026, points to a message bus: a shared communication layer where agents publish events and subscribe to them. The post recommends it for event-driven pipelines where the workflow emerges from events rather than a predetermined sequence, and where the agent ecosystem is likely to grow. The reasoning is that direct coordination becomes difficult to manage as agent count increases and interaction patterns grow complex. Her system meets both conditions, so her agents would subscribe to topics and a router would deliver the matching messages.